A developer-experience team has collected 260 internal hints to rotate in Claude Code's spinner line, some inline and some in a separate JSON file. They worry about two things: whether all of them will load, and whether one malformed entry could break everyone's settings.

For the `spinnerTipsOverride` setting, Claude Code reads at most 200 tips, counted across the inline `tips` array and the file named by `tipsFile` together. Splitting the list between the two does not raise the limit, so the team should trim it to 200.

A bad entry is not fatal. Claude Code drops an invalid entry with a debug warning instead of rejecting the settings file. When a tip never appears, the team can check it against the rules for tip objects (v2.1.247 or later), which require both `id` and `text`.